**New to Claude Code mods here. I logged `e.layers` in my `settings.read` hook and saw names like `flag`, `policy` and `plugin`. What are they, and can I pass `plugin` to `$.settings.read`?**

Each entry in `e.layers` is a `{ source, settings }` object. The `flag` layer holds the settings passed with `--settings`, the `policy` layer holds managed settings, and the `plugin` layer holds settings that enabled plugins supply.

You can't request `plugin`, though. It's a layer name only, not a `source` you can pass to `$.settings.read`. A source like `policy` does work there:

```javascript
$.settings.read({ source: 'policy' })
```

The `e.layers` field needs Claude Code v2.1.304 or later and is empty in `claude plugin test`.